Domain for Anything by WeInc, a plugin in the Claude marketplace that points a user's domain at a page they already use, comes with five starter prompts. They are "Connect my domain", "Point my domain to my Notion page", "Use my own domain", "Is this domain free?" and "Is my domain working?".